Effort, set on the agent's model, is the control for tuning thinking in Claude Managed Agents. Thinking is the reasoning Claude does before it answers, and effort changes how readily and how deeply that reasoning happens. Managed Agents sets the thinking configuration itself and keeps thinking always on, so it cannot be disabled. The agent definition has no `thinking` field, unlike a Messages API request, which accepts one. Raise effort on the agent's model for deeper reasoning, or lower it for routine work.